Remove Plugin Installation Setting, in the Plugins API for Claude Enterprise organizations, accepts an RBAC Group's ID (prefixed `rbac_group_`) as its `target` path parameter. Called that way, it deletes that group's own installation setting for an organization-owned Plugin. The members of the group then fall back to the Plugin's organization-wide setting or to the settings of the other groups they belong to. The request is `DELETE /v1/organizations/plugins/{plugin_id}/installation_settings/{target}`, and a group with no setting of its own for the Plugin yields 404.